A platform engineer evaluating Anthropic's On-Call Kit wants to see what a written-up incident conversation looks like without opening her company's real outage history. The anthropics/oncall-kit repository on GitHub includes a test-fixture corpus of incident threads under `test-fixtures/corpus/threads/`. One of them, `INC-2023.md`, dated 2026-05-21, is labeled "FICTIONAL — test fixture" in its heading, so it describes no real event.

The thread runs from alert to resolution. At 02:24 an alerts bot reports `runner-capacity` firing, and a responder named Dan Kovac picks it up. He checks `runner.available` by pool, the autoscaler logs, and node status with a read-only command:

```
kubectl get nodes | grep NotReady
```

After comparing node image and driver versions against the last known good, he names the root cause: the node pool was exhausted during release week. He scales the pool and, at the +28m mark, resolves the incident with metrics back to baseline.